**Q: Claude sent our connector a valid assertion for an email address we've never seen in that customer's workspace. Can we just create an account on the spot?**

Only under one condition: the workspace has verified that address's domain with your service. Otherwise, your authorization server should reject the request.

In Enterprise Managed Auth, which Claude offers on Team and Enterprise plans, a Claude-issued identity assertion is a signed JWT naming a current member of the issuer's Claude organization, identified by the address of their Claude account. That establishes membership in the Claude organization. Your server still has to look for a workspace member with that address, and when none exists, the choices are rejecting the request or, with a verified domain, creating the user.